**My users plug in headsets and external webcams. How do I build a device picker with the Zoom Video SDK for Web?**

List the devices first, then switch by ID, using the media stream from `client.getMediaStream()`. Three getters return what is available: `getCameraList()`, `getMicList()` and `getSpeakerList()`. Three awaited methods change the active device: `switchCamera()`, `switchMicrophone()` and `switchSpeaker()`. The partner-built Zoom plugin's video-sdk/web skill, in Anthropic's knowledge-work-plugins repository, shows the pattern:

```javascript
// Get available devices
const cameras = stream.getCameraList();
const mics = stream.getMicList();
const speakers = stream.getSpeakerList();

// Switch devices
await stream.switchCamera(cameraId);
await stream.switchMicrophone(micId);
await stream.switchSpeaker(speakerId);
```

Watch the microphone names: the getter is abbreviated to `getMicList()`, but the switch method spells out `switchMicrophone()`.